Implementers who depend on a deprecated part of the Model Context Protocol (MCP) specification can count on it staying in place until its minimum deprecation window, the period during which it must remain Deprecated, runs out. After that, deletion becomes possible during release preparation, and the people entitled to carry it out are the Core Maintainers. This ordering, window first and removal afterward, comes from MCP's Feature Lifecycle and Deprecation policy, which covers protocol messages, capabilities, transports, schema types and normative behavioral requirements.